**I just opened a breakout in the Agent SDK workshop repo. Do I have to write my own tools and helper agents from scratch?**

No. In the Agent SDK workshop (anthropics/agent-sdk-workshop), each breakout assembles its agent from pre-built components that you select in the breakout's Python `config.py`. Two lists do the selecting. `TOOL_CATEGORIES` enables named groups of tools, and `SUBAGENTS` enables ready-made helper agents that each have one role, such as researching or summarizing.

```python
TOOL_CATEGORIES = ["knowledge", "memory"]
SUBAGENTS = ["researcher", "summarizer"]
```

The same menu of components is available in every breakout. To see how they're built, read `_shared/tool_library.py` for the tool definitions and `_shared/subagent_library.py` for the sub-agent definitions.